SEP-2495, titled Event-Driven Tool Invocation, is a Model Context Protocol (MCP) proposal that addresses how an event pushed by a server re-enters the LLM. SEP-3415, the MCP Events extension (created 2026-10-05), covers subscribing to events and delivering them to the client, and leaves that application-layer step of bringing an event to the model to the client. Because SEP-2495 addresses the step SEP-3415 leaves open, the two proposals are complementary.